A Kotlin developer keeps his JetBrains editor on one monitor and runs Claude Code in a separate terminal app on the other. He wants the two to link up without a manual step, and he wants the editor extension to be installable from that terminal.

Two Claude Code keys address this. `autoConnectIde` connects automatically to a running VS Code or JetBrains IDE from an external terminal. `autoInstallIdeExtension` lets the `/ide` command install the IDE extension from an external terminal.

Their location differs from that of most settings. Both have the scope `Global config`, the short group of keys that Claude Code keeps in `~/.claude.json`. He should look for them in that file, because `~/.claude/settings.json` and the project's `.claude/settings.json` are not where these two keys are kept.